The Claude commerce agent blueprint, Anthropic's forkable repository for building commerce agents, applies one design to both of its agent types. Customer-facing agents and internal agents share the same architecture, tools, and setup, along with a presentation layer that Anthropic calls intuitive. Teams then pick the skills they need, such as catalog search or sales analytics, tuned to their industry.